An exam-prep company builds question banks overnight through batch requests, each allowing 200,000 output tokens and carrying a special header to permit that. The jobs ran on Claude Opus 4.8. Pointed at Claude Opus 5.6, they come back as errors, and the engineer double-checks the header for typos.

The header is spelled correctly, but it has no such effect on the new model. On Claude Opus 4.8, the `output-300k-2026-03-24` beta header raises the batch `max_tokens` cap to 300,000. Extended batch output isn't available on Claude Opus 5.6: a batch request with `max_tokens` above 128,000 returns an error even when that header is present.

The fix is to set `max_tokens` to 128,000 or fewer in each batch request to Claude Opus 5.6 (`maxTokens` in Java and PHP, `MaxTokens` in C# and Go). A job that needs longer output in a single turn should stay on Claude Opus 4.8.